A company that sells a hotel concierge chatbot deploys it on several clouds, depending on where each hotel chain buys. One chain asks whether its own staff, not Anthropic's, can review what safety monitoring turns up. The engineers want to know which kind of call to build on so the answer holds everywhere.

Enterprise Frontier Safeguards (EFS) fits. It lets eligible customers use supported Claude models with their safety data in a bucket that the vendor or the customer holds. For customer traffic, EFS is in beta through the Messages API on five platforms: the Claude API, Claude Models on Google Cloud (Anthropic managed), Amazon Bedrock (bedrock-runtime), Claude Platform on AWS, and Claude Models on Google Cloud (Google managed). No other API is listed for any of them, so the chatbot's EFS traffic belongs on the Messages API. Model coverage differs by platform, and the company needs Anthropic's approval first.